A refused request still costs money when it was resuming a turn and the Claude API had already started replaying the incomplete block. The charge covers the input of that request plus whatever new output was generated. The refusal category makes no difference here, since the rates for a refusal partway through the response apply to every category. This rule belongs to the beta Resumable Messages feature.